# Design note: confining the `claude` account on a Claude Code runner VM

On a Linux VM that uses the self-hosted Agent Proxy (public beta), the example systemd unit for a Claude Code self-hosted runner confines the runner in several places. The example targets Debian or Ubuntu on x86-64 and lives at `/etc/systemd/system/claude-runner.service`.

**A non-root account.** The service sets `User=claude` and `Group=claude`, and launches:

```ini
ExecStart=/usr/local/bin/claude self-hosted-runner --environment-secret-file /etc/claude/environment-secret --base-dir /workspace --capacity 1
```

**A dependency on the egress unit.** The egress rule limits where runners can connect. The runner unit declares `Requires=claude-runner-egress.service`, and its `After=` line names that unit and `network-online.target`.

**Service restrictions.** Eight settings harden the process:

```ini
NoNewPrivileges=yes
CapabilityBoundingSet=
RestrictAddressFamilies=AF_UNIX AF_INET AF_INET6 AF_NETLINK
SystemCallFilter=~@keyring io_uring_setup io_uring_enter io_uring_register
SystemCallErrorNumber=EPERM
SystemCallArchitectures=native
TemporaryFileSystem=/run:ro
PrivateTmp=yes
```

The capability bounding set has no value after the equals sign. Four address families are listed. The system call filter names the `@keyring` group and three `io_uring` calls, with `EPERM` as the error number.

**No SSH for the runner's user.** A VM that runs an SSH server should deny the `claude` account there, with one line in a drop-in file:

```bash
echo 'DenyUsers claude' | sudo tee /etc/ssh/sshd_config.d/claude-runner.conf
```

**Shutdown.** The unit ends with `KillMode=mixed` and `TimeoutStopSec=90`. Choose the timeout for your own deployment by sizing it to the runner's shutdown timing.